Scheduling is one of the reasons to use dedicated tools in a Claude API agent. Read-only tools like `glob` and `grep` can be marked parallel-safe. Route the same actions through bash, and the harness (the developer's code that handles tool calls) can no longer tell a parallel-safe `grep` from a parallel-unsafe `git push`. It must then serialize them, running one after another.